Shared acceptance of the Platform Zero Data Retention terms applies to organizations linked in Anthropic's Verification Portal. The company accepts one time, in a linked organization that's on the Claude API, and that covers the others. Two kinds of linked organization are left out: any that is HIPAA-ready, and any that isn't set to **Customer use**.